**Q: The "opportunity engine" in the Fullstory connector runs hourly and sorts fixes by revenue, right?**

Neither detail matches. As the Fullstory listing on the Claude marketplace describes it, the opportunity engine is a suggested scheduled task in which Claude compares converters with drop-offs every Monday, and it ranks fixes by users recovered. Converters are the users who completed a flow, and drop-offs are those who left it. The hourly schedule you have in mind belongs to a different suggested job in the same listing, silent-failure watch, which checks key flows for frustration without a logged error.